# Example: restarting a tutoring thread while keeping the last exchange verbatim

A chemistry tutor runs on Claude Opus 5.6 as a message thread on the Claude API with threshold compaction (beta). The thread has reached its token trigger and returned a `compaction` block with a summary. The developer wants the latest question and answer preserved exactly, so the create request for the new thread has this body:

```json
{
  "model": "claude-opus-5-6",
  "max_tokens": 16000,
  "system": "You are a chemistry tutor.",
  "thread": { "type": "create" },
  "context_management": {
    "edits": [{ "type": "compact_20260112", "pause_after_compaction": true }]
  },
  "messages": [
    {
      "role": "assistant",
      "content": [
        { "type": "compaction", "content": "Summary: the student practiced balancing equations, then asked about moles." }
      ]
    },
    { "role": "user", "content": "What is a mole?" },
    { "role": "assistant", "content": [{ "type": "text", "text": "A unit for an amount of substance." }] },
    { "role": "user", "content": "Give me a practice problem." }
  ]
}
```

The request carries the same beta headers as before, `message-threads-2026-08-12` and `compact-2026-01-12`. A tutor with tools would send `tools` too.

The first message holds the `compaction` block alone. Other blocks from that response and all older history stay out, apart from the recent turns chosen for verbatim copying. Those turns are optional, because the summary spans the entire conversation, including the triggering request's new messages such as `tool_result` blocks. When used, they follow the `assistant` message and end with a `user` message. On models with preserved thinking, their `thinking` and `redacted_thinking` blocks are removed.

Afterward, the application continues from the `id` of the new thread's first response. Its saved transcript now starts at the `assistant` message containing the block, which is the replay point after a 404 error.